Reaching a monthly spend cap on the Claude API produces an error that should not be retried. It arrives with the same status and type as an ordinary "too many requests" failure: HTTP 429 `rate_limit_error`. A retry handler that resends every 429 therefore treats the spend-cap case wrongly. Only the version caused by request volume counts as retryable.